**`client.organization.plugins.shares.list`**

`client.organization.plugins.shares.list(pluginID, { ...params })` lists the shares of an organization plugin in the Anthropic TypeScript SDK. It issues GET /v1/organizations/plugins/{plugin_id}/shares and returns a `PluginSharesPageCursor`. The `shares` resource has just this one method: `list` is all that the SDK provides for plugin shares.

```ts
// Returns PluginSharesPageCursor
const shares = await client.organization.plugins.shares.list(pluginID, { ...params });
```